**When rotating a stored MCP credential in Managed Agents, can I leave out the `type`, given that the credential already is OAuth?**

Keep it in. The `auth` array for a rotation still includes `'type' => 'mcp_oauth'`. After a token refresh, the Anthropic PHP SDK updates a credential held in a Claude Managed Agents vault through `$client->beta->vaults->credentials->update`, a beta call that takes the credential ID positionally and the vault ID as `vaultID`. Alongside the type, supply the new `access_token`, the new `expires_at`, and the new refresh token nested under `refresh`:

```php
$client->beta->vaults->credentials->update(
    $credential->id,
    vaultID: $vault->id,
    auth: [
        'type' => 'mcp_oauth',
        'access_token' => 'xoxp-new-...',
        'expires_at' => '2026-05-15T00:00:00Z',
        'refresh' => ['refresh_token' => 'xoxe-1-new-...'],
    ],
);
```